Taking a request and reading it are separate things on a Claude Enterprise MCP tunnel. Someone who copied a credential can still take requests headed for your MCP servers after you revoke it, up to the point when its open connections end, and the affected requests can fail. That person can't read the requests if the copied credential is all they have. The credential with this short remaining reach is the connect token.